An antiques appraisal app sends Claude one question about a maker's mark on a teapot, with `web_search` enabled. The response lists four `server_tool_use` blocks, although the app made a single request and contains no retry logic.

That is normal for server-executed tools on the Claude API, the tools whose code Anthropic runs. They have a loop of their own inside Anthropic's infrastructure: the model searches, reads the results, determines whether to search again, and iterates until it has what it needs, with no participation from the application. One request can therefore trigger several web searches or code executions, and the `server_tool_use` blocks show what ran. The loop has an iteration limit. If the model is still iterating when it reaches that cap, the response returns with `stop_reason: "pause_turn"` and the work is not yet complete.